Checking already-extracted content again, whether for another placement or against a new version of the ruleset, is free in Anthropic's cookbook "Content policy enforcement with Claude". Placement matters because a rule can be limited in scope, as in "only in New Jersey". Uncertainty is not settled by guessing: if a rule depends on something the model was unable to determine, a human reviewer receives the submission. These behaviors belong to the cookbook's rule engine, which makes no model calls.